**Comparing two skills in Microsoft Ads Optimizer: budget evaluation and experiment design**

Microsoft Ads Optimizer, a Claude marketplace plugin by Automations.app for Microsoft Advertising (Bing Ads), includes 11 agent skills, all read-only. Two of them deal with bidding, and the listing states an explicit limit for each.

| | `microsoft-ads-budget-bidding` | `microsoft-ads-experiments` |
|---|---|---|
| Action | Evaluates | Designs |
| Subject | Microsoft Ads budgets, automated bidding, target CPA, target ROAS and marginal efficiency | Controlled Microsoft Advertising experiments |
| Link to bidding | Automated bidding is one of the things evaluated | Bidding is one of the things an experiment can test |
| Stated limit | Works "without spending money" | Works "without launching any campaign" |

CPA stands for cost per acquisition, and ROAS stands for return on ad spend. An advertiser who wants an assessment of either target, or of budgets and marginal efficiency, would use `microsoft-ads-budget-bidding`, and the assessment involves no spending.

The experiments skill ranges beyond bidding. A controlled experiment designed by `microsoft-ads-experiments` can test bidding, messaging, landing pages or targeting. The skill produces the design and does not put a campaign live.

The difference comes down to the type of result. One skill delivers an evaluation of budgets and bidding, while the other delivers a plan for a test. Both limits match the read-only status that applies to all 11 of the plugin's skills.